**Runbook: refreshing the allowed-model list for a code analysis service**

*Purpose.* The service sends large repositories to the Claude API, so it may use only Claude models with adaptive thinking and a context window of at least 200,000 tokens. This procedure rebuilds that list with the Python SDK.

**Step 1. Query the Models API.** It reports every model's ID, display name, token limits and supported features. Use `client.models.list` for the whole set and `client.models.retrieve` for a single model. The same API is reachable over raw HTTP under `https://api.anthropic.com/v1/models/`.

**Step 2. Apply both requirements.**

```python
allowed = [m for m in client.models.list()
           if m.capabilities and m.capabilities.thinking.types.adaptive.supported
           and (m.max_input_tokens or 0) >= 200_000]

for m in allowed:
    print(m.id, m.max_input_tokens, m.max_tokens)
```

The first condition skips a model whose `capabilities` is `None` and then reads the adaptive thinking flag. The second enforces the minimum context window.

**Step 3. Leave pagination to the SDK.** Iterate the result of `client.models.list()` directly, since it fetches further pages as the loop advances. Do not switch to `.data`. If the job is run from the TypeScript SDK, the methods carry the same names and iteration paginates there too.

**Step 4. Record exact IDs.** Copy the IDs as published, for example `claude-opus-4-8`, and choose the alias when a model has one. Never extend the list by predicting what a model's ID ought to be, because the Claude API returns an error for an incorrect ID.

**Step 5. Resolve doubts.** If an expected model is missing or an ID looks unfamiliar, check the Models Overview page or query the Models API again for the latest information.